**Q: The iOS simulator runs on my Mac, so nothing on its screen leaves the machine. Fine to log in with my real account while Claude Code Desktop tests?**

A: Don't sign in to real accounts on a device Claude uses. Once Claude has access to a simulator, it can receive screenshots of the device and app debugging data, such as the text of the elements on screen. Those screenshots are sent to Anthropic and kept under your normal conversation retention settings.

This concerns the iOS Simulator pane, a public beta on macOS for Pro, Max, Ultra, Team, and Enterprise plans, which isn't available with third-party providers or in Enterprise organizations that have a HIPAA configuration enabled.